**Where did those headings come from?**

Sizes, Style, Budget, Materials, Favorite Brands and Other Notes were the topic headings in the Markdown file saved during the April 24, 2026 Claude Cookbook shopping example, whose model defaults to `claude-sonnet-4-6`. The developer specified neither those headings nor the filename, which is typically something like `/preferences.md`. Claude settled on both itself, as it can when writing to a memory store, the persistent text-file container that attaches to a Claude Managed Agents session. Memory stores are in public beta.